# Worked Example: Finding Skills and Combining Three in One Request (Python SDK)

A developer wants Claude to analyze sales data and build a presentation through the Messages API. The plan uses Agent Skills, which are folders of instructions, scripts, and resources that run through the code execution tool. Two are pre-built by Anthropic (`xlsx` and `pptx`), and one is a custom Skill the team uploaded.

First the developer checks what the workspace offers. `client.skills.list()` returns both pre-built and custom Skills, and each entry has an `id`, a `display_name`, and a `source.type`.

```python
client = anthropic.Anthropic()

for skill in client.skills.list():
    print(f"{skill.id}: {skill.display_name} (source: {skill.source.type})")
```

Passing `source="custom"` would narrow the list to custom Skills only. With the ID in hand, `client.skills.retrieve()` gives details about that one Skill:

```python
skill = client.skills.retrieve(skill_id="skill_01AbCdEfGhIjKlMnOpQrStUv")
print(skill.display_name, skill.latest_version_id, skill.created_at)
```

All three Skills then go into a single request, listed in `container.skills`:

```python
response = client.messages.create(
    model="claude-opus-5-6",
    max_tokens=4096,
    container={
        "skills": [
            {"type": "anthropic", "skill_id": "xlsx", "version": "latest"},
            {"type": "anthropic", "skill_id": "pptx", "version": "latest"},
            {
                "type": "custom",
                "skill_id": "skill_01AbCdEfGhIjKlMnOpQrStUv",
                "version": "latest",
            },
        ]
    },
    messages=[
        {"role": "user", "content": "Analyze sales data and create a presentation"}
    ],
    tools=[{"type": "code_execution_20250825", "name": "code_execution"}],
)
```

Pre-built and custom entries share one shape of `type`, `skill_id`, and `version`. The `type` value is `anthropic` for the pre-built Skills and `custom` for the uploaded one. The code execution tool is included because both kinds require it.